A lab's data-cleaning agent runs tools on a workstation under a researcher's desk. The worker process hung one evening and someone force-killed it. The next morning, new sessions that use the agent's saved dataset notes will not start there.

In a Claude Managed Agents self-hosted environment, the SDK worker `EnvironmentWorker` (Python, TypeScript or Go) normally removes each memory store's directory from `/mnt/memory/` during teardown. A killed worker never reaches teardown, so the directory is left in place. The next worker finds the path taken and refuses the work item.

The researcher must remove the leftover directory under `/mnt/memory/` before the next session that attaches that store. Edits in it that had not been synced are lost. To avoid a repeat, the lab can wire SIGTERM to cancellation and allow at least 30 seconds before a hard kill.